Someone with a report to revise, rough notes that need to become a polished draft, a shared document awaiting their review, or feedback to apply throughout a long document has one of four jobs that a Claude marketplace listing singles out as good fits. That listing is Google Docs, the plugin through which Claude reads and edits a user's documents, and these use cases are its own description of where the connection helps.